**Q: Our call targets an older Claude model and sets `temperature`, though nobody remembers why. On the 1.x Python SDK, keep it somehow or cut it?**

Cut it. `temperature`, `top_p` and `top_k` break as arguments to SDK calls on `anthropic` 1.x, and deleting them is the default fix.

Moving one into `extra_body` is justified only when all three of these are true:

1. The code still sends API version `2023-06-01` after the upgrade (1.x sends that version, while 2.x sends `2026-10-21`).
2. The call is pinned to an older model.
3. The code visibly depends on the setting.

You may meet the first two, but a value that nobody can explain fails the third. If someone later shows a real dependence, using `extra_body` is a decision for the project's owner, not a routine edit.